A support-operations dashboard should show the latest exchanges of a long cloud Cowork session. Its developer currently downloads the whole conversation in many small requests and flips the array in code. The Compliance API's remote session messages endpoint, for Claude Enterprise organizations, handles both issues with parameters. Messages arrive oldest first by default, and `order=desc` reverses that. The `limit` parameter defaults to 100 messages and accepts at most 1,000.

```bash
curl --fail-with-body -sS -G \
  "https://api.anthropic.com/v1/compliance/apps/sessions/remote/cse_01WpQrStUvXyZaBcDeFgHjK6/messages" \
  -H "x-api-key: $ANTHROPIC_COMPLIANCE_ACCESS_KEY" \
  -H "anthropic-version: 2026-10-21" \
  --data-urlencode "order=desc" \
  --data-urlencode "limit=1000"
```

Pagination follows the same `page`/`next_page` scheme as the remote session list endpoint, so paging code written for listing sessions carries over. The transcript is complete when a response has `next_page` set to `null`.